`claude-opus-4-6`, `claude-opus-4-7` and `claude-opus-4-8` select Claude Opus 4.6, Claude Opus 4.7 and Claude Opus 4.8 on the Claude API. Two models from other families also carry 4.x IDs: `claude-sonnet-4-6` is Claude Sonnet 4.6, and `claude-haiku-4-5` is Claude Haiku 4.5. The Models API maps an ID back to its display name, as this Python SDK call shows:

```python
m = client.models.retrieve("claude-opus-4-8")
m.id            # "claude-opus-4-8"
m.display_name  # "Claude Opus 4.8"
```